Priya runs the internal tools team at a logistics company. She is building a status page that shows how her organization's Claude API account is configured, and one panel is still empty. She wants a call that reads the organization's current compliance configuration so the panel has something to display.

The Claude API has a beta organization endpoint for this, named Get Compliance Settings. Its job is to retrieve your organization's Compliance Settings. The method is GET, and the path sits under `/v1/organizations`:

```
GET /v1/organizations/compliance_settings
```

Because Priya's page only displays the settings, retrieval is the operation she needs. A separate operation, Update Compliance Settings, handles changes through POST on that same path, so her status page should send GET. She also marks the panel as depending on a beta endpoint.